**Q: My script reads `spend_usd` from our organization's Analytics export in Claude for Government, and now it can't find it. Is the export broken?**

The name changed. Claude for Government release 2026.12.16.1 made a breaking change to some names in the CSV exports of an organization's **Analytics** page:

- In the **Credit burndown** file, `spend_usd` became `account_spend_usd`.
- In `export_info.csv`, `credit_from` became `credit_burndown_from`, and `credit_to` became `credit_burndown_to`.
- The **Credit top-ups** download got one date in its file name instead of a range.

Update your script to read `account_spend_usd`. If it also reads the two `export_info.csv` names, or finds the Credit top-ups file by matching a date range in the file name, change those parts too.